The skill-development skill in the plugin-dev plugin suggests questions for Claude to ask while gathering examples for a new skill. Using an image-editor skill as its illustration, it asks what functionality the skill should support, how it would be used, and "What would a user say that should trigger this skill?" It also limits the pace of questioning: Claude should not put too many questions in a single message, because that can overwhelm users. The most important questions come first, and others follow as needed.